The `agentcore` CLI installed by the `bedrock-agentcore` PyPI package was reported as broken in `LEARNINGS.md`, the deployment notes of the archived Long-Horizon Coding Agent demo (anthropics/riv2025-long-horizon-coding-agent-demo). According to those notes, the install command below brought in the SDK package and registered an `agentcore` command-line entrypoint aimed at `bedrock_agentcore.cli`, a module that did not exist.

```bash
pip install bedrock-agentcore
```

The resulting failure was:

```
ModuleNotFoundError: No module named 'bedrock_agentcore.cli'
```